**Zero and positive values of `ttlMs` in MCP**

`ttlMs`, the cache-duration hint in a `prompts/list` result under version 2026-07-28 of the Model Context Protocol (MCP) specification, has two cases. At 0, the response SHOULD be considered immediately stale, and the client MAY re-fetch every time it needs the result. At a positive value, the client SHOULD consider the result fresh for that many milliseconds, counted from when it received the response.

```json
"ttlMs": 0
```

```json
"ttlMs": 600000
```